Priya, an IT administrator at an architecture firm, routes the team's Claude Desktop traffic through the company's own model proxy. Monday morning brings three tickets. One person can't sign in, another reports a failure mentioning certificates, and a third finds no models to choose from. Her first instinct is to reinstall everything.

Her setup is Claude Desktop on third-party (3P) with an LLM gateway, and troubleshooting there begins with the exact message that the app shows. She asks each colleague for that wording before changing anything. Gateway errors fall into five groups: sign-in, certificate, model picker, context window and Auto mode problems. The message tells her which group each ticket belongs to. Problems that aren't specific to the gateway belong to general installation and setup troubleshooting, and cards about billing or limits concern spend limits on the gateway.